A site reliability engineer watches builds wait longer and longer, yet his chart shows the usual number of idle machines. Adding more seems pointless, and he wants to know what else could hold the work up.

One correlation-table row in the example runner-infra triage reference of Anthropic's oncall-kit covers this pattern. When queue age is climbing, the available-runner count is normal, and a scheduler deploy falls in the window, it usually means a scheduler regression: capacity exists but isn't being assigned. The scheduler deploy is a required part of the match, so he confirms it on the timeline of recent changes. The suggested step is to propose rolling back that deploy; in the kit, a human decides what to do. The example is fictional, and this row's provenance reads "seen 1×: INC-113".